**Can I stop Claude Code from running certain commands before they execute?**

Yes, with a hook, which is a user-defined handler that fires on a lifecycle event. A `PreToolUse` hook can inspect any tool call and exit with code 2 to deny it. Anthropic's June 18, 2026 article "Steering Claude Code" recommended hooks for anything that should happen deterministically. Blocking specific commands before they run was one of its examples, and the others were running linters after edits and posting to Slack when work completes.